**Programmatic tool calling and token use in batch jobs**

Programmatic tool calling is the Claude API feature that lets Claude invoke your tools from code running in a code execution container (tool version `code_execution_20260120` or later). In batch workloads it lowers token consumption through where the data gets processed. A supported model such as Claude Opus 5.6 writes code that receives the large result sets and works through them programmatically before anything goes back to the model. What returns is the aggregated conclusion, such as the name of the top sales region and its revenue total. The raw rows behind that figure are not returned to Claude.